**A code-review comment told me to "use the adaptive constructor" for Claude's thinking config in Go. I searched the package and found nothing. Am I missing an import?**

Your imports are fine. The Anthropic Go SDK has no `ThinkingConfigParamOfAdaptive` helper function. Adaptive thinking, the mode where Claude chooses when and how much to reason, is configured by writing the union struct literal yourself. Declare the adaptive variant as a variable, then pass its address in `OfAdaptive`:

```go
adaptive := anthropic.ThinkingConfigAdaptiveParam{Display: anthropic.ThinkingConfigAdaptiveDisplaySummarized}
params := anthropic.MessageNewParams{
    Model:     "claude-sonnet-5-6",
    MaxTokens: 16000,
    Thinking:  anthropic.ThinkingConfigParamUnion{OfAdaptive: &adaptive},
    Messages: []anthropic.MessageParam{
        anthropic.NewUserMessage(anthropic.NewTextBlock("Plan a three-step database migration.")),
    },
}
```

Note the `&`: the union takes the address of `adaptive`. This mode is recommended for Claude 4.6+ models, including Claude Sonnet 5.6.